**Who executes a custom tool in Managed Agents?**

*I defined a custom tool on my Claude Managed Agents agent and expected the agent to run it by itself. Where does the code actually execute?*

Your own application runs it. A tool with `type: "custom"` in the agent's `tools` array is executed by the API client rather than by the agent. The definition carries a name, a description and an input schema. When the agent calls the tool, the call reaches your client as an `agent.custom_tool_use` event, and each such event says what the client does next. Your code therefore has to read those events and act on them, since the tool's `permission_policy` can lead the server to allow a call, ask for confirmation or refuse it. Custom tools are defined through `POST /v1/agents`, in beta under the header value `managed-agents-2026-04-01`.